The `signal` option of the TypeScript `EnvironmentWorker`, the beta SDK helper that runs tools for Claude Managed Agents in a self-hosted sandbox, is how its always-on `.run()` loop gets stopped. It takes the signal of an `AbortController`, and handlers for SIGTERM and SIGINT call `abort()` on that controller. Here `client`, `environmentId` and `environmentKey` are the Anthropic client and the environment's ID and key.

```typescript
const ctrl = new AbortController();
process.once("SIGTERM", () => ctrl.abort());
process.once("SIGINT", () => ctrl.abort());

await new EnvironmentWorker({
  client,
  environmentId,
  environmentKey,
  workdir: "/workspace",
  signal: ctrl.signal
}).run();
```